A change that touches test files calls for pr-test-analyzer, while one that alters error handling calls for silent-failure-hunter. Added comments or docs bring in comment-analyzer, and added or modified types bring in type-design-analyzer. Only one agent, code-reviewer, applies to every change. Polishing and refining by code-simplifier comes later, once the review has been passed. This mapping from changes to agents is how `/pr-review-toolkit:review-pr`, the review command of the PR Review Toolkit plugin, determines the applicable reviews.